Priya runs observability for a logistics company. On Monday, traces stopped arriving at her collector, and three colleagues had edited its settings the week before. She wants to know which values moved.

The Compliance API activity feed records these edits. A telemetry destination is an endpoint registered to receive an organization's telemetry, and each configuration change to one appears as a `platform_telemetry_destination_updated` activity:

```http
GET /v1/compliance/activities?activity_types[]=platform_telemetry_destination_updated
```

Its optional `updates` array lists value changes in a fixed order: `endpoint_url` when the endpoint URL changed, `traces_endpoint_url` when the traces URL changed, `traces_content_mode` when the content mode changed, and `workspaces` when the workspaces type ("all", "include" or "exclude") changed. If none of those four changed, the array is empty. Priya can still read `updated_fields` for the names of changed settings such as "headers" or "state", though header names and values are never included.